**Q: Checking my reading of the `anthropic_beta_bedrock_agent` schema: `created_by.role_actor` has an ARN plus an ID, but `created_by.root_user_actor` has only an ARN?**

That reading is right. The `anthropic_beta_bedrock_agent` resource in the Anthropic Terraform provider manages a Managed Agents agent on Amazon Bedrock, and these two nested attributes of `created_by` differ in their fields. Under `created_by.role_actor` there are two strings: `arn`, the IAM role's ARN, and `role_id`, the IAM role's unique ID. Under `created_by.root_user_actor` there is one string, `arn`, which is the root user's ARN, and no ID field accompanies it. All three of these fields are read-only, so a configuration does not set them.